**Space-free values for MCP prompt arguments**

Arguments of an MCP prompt, the inputs people fill in when running a server's saved message, work best when their values have no spaces. Claude Code splits typed input at each space, so a value containing one would need quotes. A date written as `2027-03-01` avoids that. When a value has to consist of several words, have people join them with hyphens, as in `design-review`.